**Getting pipeline, deal, and contact data into a channel**

A sales team that wants to ask Claude about the state of a deal, a contact, or the pipeline from inside a channel needs Claude Tag to be able to read HubSpot. The feature that provides this is the HubSpot connector, which an admin adds under Organization settings > Claude Tag > Claude's connectors. Its reach is tied to where it is switched on: Claude reads that HubSpot data in the channels where the connector is on.